A QA tester at a small travel startup has seen the same sideways-scrolling bug return after three releases. He wants proof that a fix works now and a way to catch the bug if it comes back.

Anthropic's article "Build responsive web layouts" covered both needs in the last two steps of its example dashboard refactor with Claude Code, a command-line tool. First, the updated styles were tested at viewport sizes of 320px and 512px to confirm that there was no horizontal overflow and that the layout responded correctly at each breakpoint.

Then Claude Code generated a Playwright test suite that validated responsive behavior across real device sizes: iPhone SE, iPhone 12, iPad, iPad Pro and Desktop. The article gave the suite's purpose as preventing future regressions, meaning old layout faults that reappear after later changes.